**Q: How should I write up examples and known errors in a Claude skill's SKILL.md?**

The template recommended in Anthropic's guide to building skills for Claude gives each a fixed shape. An entry under Examples covers one common scenario as "User says / Actions / Result". An entry under Troubleshooting names a common error message, then gives its "Cause" (why it happens) and "Solution" (how to fix it).

```markdown
## Examples

### Example 1: [common scenario]
User says: "Set up a new marketing campaign"

Actions:
1. Fetch existing campaigns via MCP
2. Create new campaign with provided parameters

Result: Campaign created with confirmation link

## Troubleshooting

### Error: [Common error message]
Cause: [Why it happens]
Solution: [How to fix]
```

Both sections can be extended with more entries as needed.